**Q: I'm new to this. My deal has a half-built workbook, three years of statements and a covenant package from the relationship manager. How do I get all of that in front of Claude?**

You have two ways to supply context for credit underwriting in a Claude Cowork conversation. One is to drag the files in directly: the underwriting workbook, the financial statements and the covenant package. The other is to give Claude access to the deal folder in the Claude desktop app, so it reads the workbook from where it already sits.

Either route gives Claude what it needs from your own files to check ratios against policy and to spot model assumptions that disagree with the statements. Borrower filings and peer spreads come separately, through the S&P Global connector, which you need to enable.